**Publishing an MCP server from CI with your own domain**

When a GitHub Actions workflow should authenticate to the MCP Registry through a domain name instead of GitHub OIDC or a Personal Access Token, it uses the DNS login mode of the `mcp-publisher` command-line tool. Two commands run in order: first the login, with your real domain substituted for `example.com` and the key supplied from the `MCP_PRIVATE_KEY` secret, then the publish. The registry is in preview, so breaking changes or data resets may occur before general availability.

```yaml
- run: ./mcp-publisher login dns --domain example.com --private-key ${{ secrets.MCP_PRIVATE_KEY }}
- run: ./mcp-publisher publish
```